**Q: Experienced with containers, first time hosting the Claude Agent SDK. How should I decide on an architecture, and is there working code to start from?**

Treat it as two decisions. The first is the session pattern, and the criterion is container lifetime compared with the lifetime of the sessions it serves. A container created for one task and destroyed when that task ends, for example, is the ephemeral pattern.

The second decision is where the container runs. Anthropic's hosting cookbook, in the `anthropics/claude-cookbooks` repository on GitHub, includes deployable code for three targets: local Docker, Modal, and Kubernetes. The notebook is `claude_agent_sdk/07_Hosting_the_agent.ipynb`, and the deployable code is in the `claude_agent_sdk/hosting` directory.